# Pairing a Claude Haiku 4.5 executor with an advisor

The advisor tool, a beta feature of Claude Platform, splits work between two models. The executor is a faster model that carries out the task. The advisor is a higher-intelligence model that the executor consults mid-generation for strategic guidance. On the Messages API, the pairing is created by adding a tool of type `advisor_20260301` to the request's `tools`, with the advisor model named inside that tool. The tool takes `max_uses`, `max_tokens` and caching options.

When Claude Haiku 4.5 is the executor, seventeen advisors are accepted:

| Family | Accepted advisor IDs |
| --- | --- |
| Mythos | `claude-mythos-5-2`, `claude-mythos-5-1`, `claude-mythos-5` |
| Fable | `claude-fable-5-2`, `claude-fable-5-1`, `claude-fable-5` |
| Opus | `claude-opus-5-6`, `claude-opus-5-5`, `claude-opus-5`, `claude-opus-4-8`, `claude-opus-4-7`, `claude-opus-4-6` |
| Sonnet | `claude-sonnet-5-6`, `claude-sonnet-5-5`, `claude-sonnet-5`, `claude-sonnet-4-6` |
| Haiku | `claude-haiku-5-5` |

One model is noticeably missing from the table: Claude Haiku 4.5 itself. It can act as the executor, but it cannot advise another instance of Claude Haiku 4.5. A developer who wants a Haiku-family advisor for this executor names Claude Haiku 5.5. Claude Sonnet 4.6 is another valid choice.

The feature is offered in beta in three places: the Claude API, Claude Platform on AWS, and Claude Models on Google Cloud (Anthropic managed). Each platform has its own list of supported models, so a valid pair also has to consist of models listed for the platform in use. Claude Platform on AWS, for example, lists no Claude Mythos models for the advisor tool.